How can a coding agent be brought to a clean finish before its token consumption runs too high? Tool-heavy work on the Claude Messages API adds up over many iterations, and one approach is to count how often the conversation gets summarized. The application asks the API to stop after each summary, adds one to its own counter, and uses the count to estimate total usage against a budget. The summarizing feature is threshold compaction (beta `compact-2026-01-12`, edit type `compact_20260112`), and the setting that creates the stop is `pause_after_compaction`.